`null` means different things on a `fallbacks` entry depending on which Claude API server-side fallback beta is sent. Under `server-side-fallback-2026-07-01` it unsets the value, so the attempt gets the fallback model's default in place of the request's value; `max_tokens` is the exception, where `null` counts as not set. Under `server-side-fallback-2026-06-01` it always counts as not set. With the 2026-07-01 beta, a client library that writes unset fields as `null` clears these settings on every entry. The SDK omits unset fields.

```json
{ "model": "<fallback model ID>", "thinking": null }
```